**Q: I've built a few MCP servers, and my tools' return values are where I expect the weak spots. Does Anthropic's evaluation guidance say anything about testing those?**

It does. The MCP Server Evaluation Guide in the mcp-builder skill says questions should stress-test tool return values. A question may elicit tools that return large JSON objects or lists, overwhelming the LLM. Questions should also require understanding several kinds of data, which the guide calls modalities: IDs and names; timestamps and datetimes (months, days, years, seconds); file IDs, names, extensions and mimetypes; and URLs, GIDs and the like. More broadly, the questions should probe whether a tool can return all useful forms of data.